"My automation account is allowed to switch roles, so why can't the workflow do it?" A build engineer asks this while wiring GitHub Actions for the long-horizon coding agent demo, the archived `anthropics/riv2025-long-horizon-coding-agent-demo` repository that turns GitHub issues into applications on AWS Bedrock AgentCore.

The demo's `LEARNINGS.md` records the same gap. In that deployment, the GitHub Actions IAM user could call `sts:AssumeRole` but not `sts:TagSession`. According to the file, configuring `role-to-assume` in the `aws-actions/configure-aws-credentials@v4` action requires both permissions, so having `sts:AssumeRole` alone is not enough.

The fix was to add `sts:TagSession` alongside `sts:AssumeRole` in the IAM user's policy. The engineer should check that both actions appear there.